**Q: Is there a common finishing routine across the chart examples in Anthropic's data-visualization skill? I'd like my figures to match.**

**A:** The line, bar and histogram patterns in this skill, part of the Data Analyst plugin in anthropics/knowledge-work-plugins, all end the same way. Each hides the top and right spines, which are the border lines of the plot area. Each then calls `plt.tight_layout()` and saves the figure with `dpi=150` and `bbox_inches='tight'`. The file name changes per chart; this version uses the bar chart's:

```python
ax.spines['top'].set_visible(False)
ax.spines['right'].set_visible(False)

plt.tight_layout()
plt.savefig('bar_chart.png', dpi=150, bbox_inches='tight')
```